**When the Console shows "Delete app" and billing has stopped**

All billing as an OAuth app has stopped, each exchange of a one-time linking code is refused by `auth.claude.com`, and the Claude Console shows a **Delete app** button with a message that the service account no longer exists. In Linked billing (Claude Platform OAuth, beta), these signs mean that the app's operator service account was archived. The app can be kept despite the button. The block on billing and code exchanges lasts until a new operator service account is set for the app.